Checking open items, reading an account sheet (Kontoblatt), going through item lists, or viewing the accounts, bank accounts and payments of a GmbH or UG are bookkeeping tasks that Claude can perform with the user's permissions. Claude can also record payments from bank statements, asking first because that is a change. These abilities come from the Legistry connector in the Claude marketplace.